# How to follow session state between turns with the Python Agent SDK

An interactive app that uses `ClaudeSDKClient`, the Claude Agent SDK for Python class that reuses one session across exchanges, can track the session's state after a turn ends.

**1. Turn the events on.** Set `CLAUDE_CODE_EMIT_SESSION_STATE_EVENTS=1`.

**2. Watch for the right class.** State changes come through as `SystemMessage`, the dataclass for system messages with metadata. It has a string `subtype` and a `data` dict, and it is the form taken by any subtype without a dedicated dataclass. The subtype to match is `session_state_changed`, and the state is in `message.data["state"]`. The states it can carry are listed by the `SDKSessionStateChangedMessage` type.

**3. Pick the iterator that continues past the result.** Loop over `receive_messages()`. The other iterator, `receive_response()`, finishes at the `ResultMessage`, and a `session_state_changed` message can come after that result, where the shorter loop would not see it.

**4. Log why the turn ended.** The same loop can record the stop reason. Take it from the `ResultMessage`, because the `stop_reason` field on an `AssistantMessage` is usually `None`.

```python
from claude_agent_sdk import ClaudeSDKClient, ResultMessage, SystemMessage


async def watch(client: ClaudeSDKClient):
    async for message in client.receive_messages():
        if isinstance(message, ResultMessage):
            print("turn ended:", message.stop_reason)
        elif (
            isinstance(message, SystemMessage)
            and message.subtype == "session_state_changed"
        ):
            print("state:", message.data["state"])
```

The check on `subtype` matters because other subtypes arrive as `SystemMessage` too, and this function ignores them.